Eight headings organize the product requirements document (PRD) format used in Anthropic's product-management plugin. The document opens with a Problem Statement, then covers Goals and Non-Goals. User Stories and Requirements follow, and after them come Success Metrics. It closes with Open Questions and Timeline Considerations. The skill that defines and generates this layout is write-spec.